Jun builds a language tutoring app, and his users want the AI tutor to recall last week's lesson instead of starting fresh every time. He asks his cofounder whether adding that has any security side.

It does, according to Anthropic's guide "Zero Trust for AI Agents". The guide calls the capability context persistence, which allows agents to maintain memory across sessions. It names three kinds of things remembered: previous interactions, learned preferences and knowledge. Remembering them makes AI assistants more capable, which is the improvement Jun's users are requesting. The guide adds that the same capability also creates new data protection needs. It lists context persistence among the traits of agentic systems, AI that runs multi-step operations with varying autonomy, that raise security considerations, so Jun should plan the memory feature with both effects in view.